Field groups govern requests on a Claude API message thread (beta), the feature that holds a conversation on the server between turns. A field's group sets when you send it and whether its value can change.

- **Create-only:** `system` and `tools`, sent just on the request that creates the thread.
- **Fixed:** fields such as `model` and `thinking`, sent on every request with the create request's values.
- **Free:** `max_tokens`, `stop_sequences`, `stream`, `metadata`, `service_tier`, and other fields that have no thread-specific rule. These may differ each turn.